Before an agency's balance runs low, its administrators receive burndown alerts. The same administrators can see usage broken down by user and by model, and they can set spend and model limits for each group by defining user tiers. These controls belong to Claude for Government, the Anthropic platform for federal and state agencies.